A manufacturer's .NET team maintains a warranty-claims portal in C#. They want Claude to sort incoming claim descriptions, and procurement has asked that the usage be billed through AWS Marketplace like their other tools.

Claude Platform on AWS covers this. Anthropic operates it, while authentication (SigV4 request signing), access control (AWS IAM) and billing (AWS Marketplace) run through AWS. C# support is in the `Anthropic.Aws` package:

```bash
dotnet add package Anthropic.Aws
```

The portal creates its client from the `AnthropicAwsClient` class:

```csharp
var client = new AnthropicAwsClient();
```

Two values must be available for this argument-free form: the AWS region in `AWS_REGION`, and the ID of the team's Claude workspace in `ANTHROPIC_AWS_WORKSPACE_ID`. Neither has a default. After construction the client is used like the regular Anthropic client, and claims are sent to a bare model ID such as `claude-opus-5-6`, without an `anthropic.` prefix.